**The four `--claude-button-*` variables**

`.claude-button` declares four CSS variables that hold the colors of the Claude button in Claude Platform OAuth (beta). With that class alone, they carry the light values:

```css
.claude-button {
  --claude-button-fill: #FFFFFF;
  --claude-button-fill-hover: #F5F4ED;
  --claude-button-text: #141413;
  --claude-button-border: #87867F;
}
```

The full rule also sets layout, padding and font. `claude-button-dark` gives new values to the same four variables and does nothing else, so it accompanies `claude-button` on the element and never replaces it.